`processWrapper`, the Claude Code settings key (v2.1.210 or later) that holds the path of a corporate launcher, appears on the security approval dialog when an organization delivers it through remote managed settings. It is listed there because it is a named setting, and it sits alongside the other settings that run administrator-supplied executables. The key carries the same value as the `CLAUDE_CODE_PROCESS_WRAPPER` environment variable.